Suppose a real response has an enum member, a field or a nullability that the generated types of the Anthropic SDK for Rust cannot represent. That counts as a spec bug. Faulty retries, SSE decoding, serialization or request building count as a generator bug instead. Either way the repair belongs upstream, in the spec or the generator, and a contributor whose local patch must go in sooner notes in the PR that the real fix is upstream. The classification comes from the anthropic-sdk-rust CLAUDE.md.